The skill-creator updates that Anthropic announced on March 3, 2026 were available on that date in Claude.ai and in Cowork. In those two products, a user gets started by asking Claude to use the skill-creator. Claude Code users have two routes: they can install the plugin, or they can download it from Anthropic's repo. The updates help authors write evals and run benchmarks for their Agent Skills.